**Image blocks with a `url` source**

`url` is one of two image source types in the Claude Messages API, the other being `base64`. With it, the image block's `source` sets `type` to `url` and gives the image's address in a field that is also named `url`. The block belongs in a `user` message's `content` array, and a `text` block in the same array holds the question. In Python:

```python
{
    "role": "user",
    "content": [
        {
            "type": "image",
            "source": {
                "type": "url",
                "url": "https://platform.claude.com/docs/images/vision-example.jpg",
            },
        },
        {"type": "text", "text": "What is in the above image?"},
    ],
}
```